The AdisInsight connector for Claude lets users find clinical trials. Its Claude marketplace listing gives five criteria for these searches: compound, sponsor, indication, phase and status. The compound is the drug under study, the sponsor is the party behind the trial, and the indication is the condition being treated. Trial data comes from the pharmaceutical drug and clinical trial intelligence database powered by Springer Nature.